An IT administrator, Kwame, manages his company's Claude Enterprise plan. He is building a tailored role for a few engineering managers and wants it to include the automated pull request reviewer, but he can't find that capability while creating the role.

Kwame hasn't overlooked anything. Code Review for Claude Code, the feature that analyzes GitHub pull requests and posts inline comments, is not available to add to a custom role on Enterprise plans at this time.

Enabling it is a job for an Owner or Primary Owner, who turns on Code Review once for the organization and selects which repositories to include. That person also needs permission to install GitHub Apps in the GitHub organization. Code Review can't be used by organizations with zero data retention enabled.